nCino Mortgage Admin MCP, a Claude marketplace plugin with which administrators can add and update state licenses in nCino Mortgage, lists state license tools for two kinds of license holder. In the names below, the first three concern loan officers and the last two concern organizations:

```
ncino_mortgage_create_loan_officer_state_license
ncino_mortgage_get_loan_officer_state_license
ncino_mortgage_list_loan_officer_state_licenses
ncino_mortgage_create_organization_state_license
ncino_mortgage_get_organization_state_license
```